**What's this `mcp_tool_listing` block in my Claude API response, and do I need to keep it?**

It's a record of the tool list that the API fetched from an MCP server. Keep it if you want that list held steady: sending the block back pins the list. It arrived on September 22, 2026 as part of a beta on the Claude API that takes two headers together, the MCP connector's `mcp-client-2026-09-15` and `inline-tools-2026-09-15`. With both, the definition in a `tool_addition` block, which adds a tool from inside a mid-conversation system message, can be an MCP toolset. The response then records each server's fetched tool list in an `mcp_tool_listing` block.